During an authentication flow, an app built on the TypeScript Agent SDK receives status messages in its stream. They can be picked out by `type: "auth_status"`. Each one holds the boolean `isAuthenticating`, a string array named `output`, a `uuid` and a `session_id`, and it may or may not include an `error` string. The SDK's name for this message type is `SDKAuthStatusMessage`.

```typescript
import { query } from "@anthropic-ai/claude-agent-sdk";

for await (const message of query({ prompt: "Hello" })) {
  if (message.type === "auth_status") {
    console.log(message.isAuthenticating, message.output, message.error);
  }
}
```